A seventh-grade teacher must get several below-level readers through the same demanding article as everyone else and wants concrete supports to put on the page. The English language arts (ELA) reference of Anthropic's `k12-lesson-differentiation` skill lists acceptable scaffolds, meaning supports that help thinking without revealing answers. One is chunked reading with guided annotation cues, for example: "As you read this paragraph, mark: the main idea (circle), one piece of evidence (underline), one word you don't know (?)". Another is vocabulary support: 3–5 pre-taught key terms, defined in student-friendly language and available during both reading and writing. A third is a graphic organizer matched to the literacy task, such as a main idea + evidence organizer for informational reading comprehension.